**Q: I'm new to Binder Gauntlet. What is its back-tests page supposed to tell me?**

It addresses two questions that arrive with every panel of binder designs. First, does the scoring screen recognise proteins known to bind the target and reject proteins that do not? Part 3 of the skill's rubric answers that with four controls, and section 1 of the back-tests page widens the test to marketed antibodies, published de novo binders and format-matched decoys. Second, on the properties a developability group computes first, do the designs resemble proteins that have been given to patients? No answer key exists for miniproteins, so section 2 supplies a public reference panel of marketed, clinical-stage and research small proteins with their computed descriptor ranges. Binder Gauntlet is in Anthropic's anthropics/life-sciences repository.